`browserFallback` moves a gateway or Amazon Bedrock sign-in in Claude Desktop on 3P (19.28495.1 or later) from the OS identity broker to the browser, but it doesn't bypass Microsoft Entra Conditional Access. Your policies apply in the browser too. Where a policy requires a compliant or managed device, the default browser must be integrated with device identity. Where a policy requires token protection, leave `browserFallback` off.